**Decision Guide: Choosing an Optibot Review Mode and Sign-In Method**

Using the Optibot Code Review plugin for Claude Code involves two choices: which of its three review modes fits the code, and how to authenticate. Both are expressed as natural-language requests to Claude.

**Which review mode?**

- *The edits are local and not yet committed.* Use the mode for uncommitted local changes. A fitting prompt is "review my changes with optibot".
- *The work sits on a branch that should be checked against a base branch.* Use branch comparison, which sets the working branch against a base such as main. Ask Claude to "use optibot to compare my branch against main".
- *The changes exist as a standalone diff or patch file.* Use file analysis, with a request such as "run optibot review on this diff file".

**Which sign-in method?**

Authentication management and CI/CD (continuous integration and delivery) integration are both part of the plugin, and there are two ways to authenticate.

- *A person is working interactively.* OAuth login suits this case. The setup phrase is "log in to optibot".
- *The review runs in a headless environment, such as GitHub Actions.* API keys cover this case. Saying "create an optibot API key for CI" is the setup step, and using a key lets automated code review become part of a deployment pipeline.